`allowed_inference_geos` and `default_inference_geo` are workspace-level inference geography controls, and both are available on Claude Platform on AWS. The second one matters when a request leaves out `inference_geo`, the per-request parameter for choosing where inference runs. Such a request takes the workspace's `default_inference_geo` when one has been configured, and it uses `global` when none has.